**Finding npm logs from sandboxed Claude Code commands**

To find the npm logs produced by a command that Claude Code ran in its sandbox on macOS or Linux, look in the sandbox's temp folder. Version 2.1.359 (January 5, 2027) redirected the logs there. The home-folder location, `~/.npm/_logs`, lost its default write access for sandboxed commands as part of that release.